A food distributor runs a staff-only assistant for warehouse procedures on Claude Models on Google Cloud (Anthropic managed). Its organization already has Legacy zero data retention (Legacy ZDR), and its Enterprise Frontier Safeguards (EFS, in beta) application was approved. The developer is hunting for a switch that lets the assistant call a Covered Model, one that requires data retention, under Legacy ZDR.

The data retention exemption does this, and its trigger is the organization's use setting. On Claude Models on Google Cloud (Anthropic managed) and on Claude Platform on AWS, an eligible organization receives the exemption once it is set to internal use.

The Verification Portal doesn't ask about use on these platforms, so the developer asks the Anthropic account team or support to set it. The exemption applies to supported Covered Models, doesn't turn Legacy ZDR on, and leaves out organizations with HIPAA readiness turned on.